**I only know our Slack workspace by the ID that Slack itself shows. Where does that appear in Terraform when I list Claude Tag workspaces?**

In the Anthropic Terraform provider's `anthropic_beta_claude_tag_slack_workspaces` data source, each entry in `items` has a read-only `slack` attribute. It holds one field, `workspace_id`, a String containing Slack's own identifier for the workspace. The value starts with `T`, in a format such as `T0123ABCD`. The optional `slack_workspace_id` argument takes this same Slack identifier, so it can narrow the result to one workspace:

```hcl
data "anthropic_beta_claude_tag_slack_workspaces" "one" {
  slack_workspace_id = "T0123ABCD"
}
```

The provider is in public beta, and breaking changes may require updates to your configuration.